A tester has reported that the date picker skips a day, and Kwame, a front-end developer, wants to hand it off. He isn't sure what his request should contain.

With Claude Tag in the channel and the repository connected, he replies in the bug report's own thread and covers three things: ask Claude to reproduce and fix the bug, name the repository, and say when to stop. For example:

```
@Claude please reproduce and fix this bug in the booking-web repository.
Stop once a draft PR is open and CI passes.
```

The repository name matters because Claude clones it only once it is named. The stopping point, such as an open draft pull request with passing CI, tells Claude when the fix is finished.